**Internet access in the code execution tool: disabled**

Internet access is completely disabled, for security, in the container used by the Claude API code execution tool. No outbound network requests are allowed from code that runs there. One consequence concerns dependencies: Claude can't download or install additional packages at runtime, so the pre-installed libraries, such as pandas, numpy and matplotlib, are the only ones available.